# Four Misconceptions About Prompt Caching on the Claude API

**"Once caching is on, my agent stops resending its history."**
The history still travels. With prompt caching enabled on the Claude API, every turn of an agentic task sends the full conversation again. The difference appears on the bill: whatever is already cached is charged at the model's cache-read rate, and not at the base input rate.

**"The first message of a task is paid for once."**
It goes out with every later request. In a task that runs for 40 turns, the opening turn is transmitted 40 times, since each request includes everything that came before it. Caching attacks this repetition by making the repeated tokens cheaper, while their count stays the same.

**"A cache read costs the same percentage on every Claude model."**
A cache read is a small fraction of base input, but the size of that fraction varies from model to model. A figure remembered from one model can't be carried over to another. Look up the rate for the model that the workload actually calls.

**"Caching is something to switch on during a cost crunch and remove later."**
Prompt caching is a free win, meaning that it lowers what you pay without lowering output quality. Among all the ways to reduce Claude API spend it is the one to work first, and it remains enabled permanently. The resending continues for as long as the agent runs multi-turn tasks, so removing the cache would put that repeated input back at the base rate.